An invoice-extraction tool built on Claude improved its average eval score after a prompt change, yet its developer suspects handwritten invoices got worse. An average alone cannot confirm that.

The per-case table on a custom hillclimb results page can. A hillclimb is the loop in Claude Platform's eval workflow that tries successive variants of an app and scores each one, and a custom page is one built beyond the standard `report.html`. Below the variant rows, the page carries a table with one row per eval case and every variant's score side by side, with rises and falls marked. The table is sortable or grouped by `tags[0]`, the first tag on each case, with a mean per group. If handwritten invoices share a first tag, their group mean shows directly whether a variant hurt them.